**Our teams use Claude Code on different clouds, plus one internal gateway. Which of them get the watchdog that aborts when no bytes arrive?**

That is Claude Code's byte-level watchdog, and its coverage falls into three groups. It runs on the direct Anthropic API, on Claude Platform on AWS, and on gateway connections, which includes your internal gateway if it's reached through a custom `ANTHROPIC_BASE_URL`.

On Amazon Bedrock it is opt-in and applies to `vnd.amazon.eventstream` responses. Turn it on with:

```bash
export CLAUDE_ENABLE_BYTE_WATCHDOG_BEDROCK=1
```

Teams on Google Cloud's Agent Platform or Microsoft Foundry don't get it. Setting `CLAUDE_ENABLE_BYTE_WATCHDOG=1` won't help them either, because that variable can't extend the watchdog to a connection type it doesn't cover.